A CTO and a junior Site Reliability Engineer (SRE) bring very different experience to observability data, the monitoring data that shows how a company's systems are running. Letting both of them reach that data through ordinary conversation is the purpose of the multi-agent assistant that Grafana Labs built on Claude through the Claude Platform. The company, a medium-sized North American software maker, calls the product Grafana Assistant.